Exploring TeamCity builds, viewing their logs, starting jobs, and managing queues and agents are tasks that Claude can take on with a plugin from the Claude marketplace on claude.com, according to that plugin's listing, which adds that other tasks are covered too. The plugin offering them is an agent skill built around the `teamcity` command-line interface, and it is listed under the name TeamCity CLI.